**Code execution tool or bash tool for data analysis?**

*I want Claude to analyze sales figures and produce an output file. The bash tool runs commands, so is code execution just another name for it?*

They are separate Claude API tools, and they run in different places. The code execution tool (`code_execution`) runs Python and Bash code in a sandboxed container to analyze data and generate files. It is a server tool, so it runs on Anthropic's infrastructure and you write no handler code.

The bash tool is a client tool: your own application has to run each shell command and return the `tool_result`. For analysis and file generation with nothing to execute on your side, choose code execution.